On her first week at a new job, a junior DevOps engineer was told to get the team's AWS operations and security agents working inside Claude Code. She expected to memorize a set of commands and asked where to begin.

Using the AWS Agents for DevSecOps plugin takes three steps in order. She installs the plugin, then configures her AWS credentials, and then gives natural-language prompts. Requests are conversational, and the plugin's listing offers four examples:

- "Investigate why my service is returning 500 errors"
- "Scan this directory for security vulnerabilities"
- "Run a pentest against my staging endpoint"
- "What's alarming in my Grafana dashboards?"

The first and last match the incident response and telemetry work of AWS Ops Agent. The middle two match the code scanning and penetration testing ("pentest") work of AWS Security Agent.